Saving analysts hours and shortening deal cycle times is the benefit Anthropic claims for Claude in investment banking and private equity, where teams spend most of their time on documents built fast and reviewed by senior bankers. The faster drafting applies to LBO model build and analysis, CIM / teaser creation, comps tables and valuations support, and pitch books. This list of examples, not meant to be complete, comes from the guide "Claude for the financial industry."